The onboarding checklist for a municipal parking-permit chatbot has a blank line labeled "Claude sign-in." The team calls Claude Models on Google Cloud (Anthropic managed) with the `ant` CLI, and a new hire can't decide whether to write "browser login" or "Console key." Neither belongs there. For this offering, `ant` authenticates with Google Application Default Credentials instead of `ant auth login` or an API key.

The checklist needs four entries:

1. Set up Google Application Default Credentials.
2. Supply the project ID and workspace ID, with `--google-cloud-project` and `--google-cloud-workspace-id` or with `ANTHROPIC_GOOGLE_CLOUD_PROJECT` and `ANTHROPIC_GOOGLE_CLOUD_WORKSPACE_ID`.
3. Leave competing settings unset. An API key, an authentication token, a configuration profile, or Anthropic's federation variables can take precedence.
4. Run `ant auth status` and look for `(active)` on the `Google Cloud` row. Repeat any flags from step 2 on that command.